Three cross-organization needs in the Claude for Government Analytics API each have a parameter that only a tenant usage key (beta) can use. To get the remaining organizations when one is excluded by its **Config** settings, add `allow_excluded_organizations=true`. To see rows per organization, add `group_by[]=organization_id`. To limit a request to at most 100 chosen organizations, take their `id` values from the `organizations` list in a response and pass them in `organization_ids[]`, as this request does:

```http
GET https://<claude-for-government-host>/gateway-api/v1/organizations/analytics/cost?starting_at=2026-10-01T00:00:00Z&ending_at=2026-11-01T00:00:00Z&group_by[]=organization_id&organization_ids[]=org_00000000-0000-0000-0000-000000000000
x-api-key: <your-tenant-usage-key>
anthropic-beta: analytics-usage-cost-2026-08-24
```